# Help desk comparison: three "can't" messages in the Claude Office add-ins

When an organization on an Enterprise plan blocks Microsoft Purview sensitivity labels, Claude needs two things to decide whether it may read an item: the item's label and the organization's list of blocked labels. Three similar-looking messages report that one of them is unavailable.

| Message | Add-in | What is missing |
| - | - | - |
| "Can't verify this document" | Claude for Excel, PowerPoint, Word | The document's label |
| "Can't check your organization's policy" | Claude for Excel, PowerPoint, Word | The organization's list |
| "Can't check this email's label" | Claude for Outlook | The label or the list |

For **"Can't verify this document"**, ask whether the file is password-protected, which is one example of a cause. The member should select "Try again" if that option is on screen, and should open the document in the desktop app if they are working on the web. Failing that, they use a different document or ask the admin.

For **"Can't check your organization's policy"**, start with the connection. The message appears when the list could not be loaded on a device that already knows the organization blocks labels. After checking the connection, the member selects "Try again".

For **"Can't check this email's label"**, the first step is "Try again" followed by finishing the Microsoft sign-in. A screen that reads "This Outlook client doesn't support Microsoft Graph sign-in" points to the client, so the member updates Outlook or uses Outlook on the web. Any other case goes to the admin, who checks Microsoft Graph consent.